You use Claude first and pay afterward on the AWS Marketplace and Azure Marketplace routes, with no way to load credits in advance. Usage accumulates as Anthropic sends hourly reports of Claude Consumption Units (CCUs), the marketplace billing unit, and a monthly invoice follows. AWS Marketplace receives the reports for Claude Platform on AWS, and the Azure Marketplace receives them for Claude in Microsoft Foundry. This payment model is called arrears-only, or postpaid, billing.